**Q: I've set `max_uses` low on Claude's web fetch tool, so oversized pages can't hurt my token bill, correct?**

A: Not quite. `max_uses` caps how many fetches Claude makes, and a single fetch can still be large: a 500 kB research paper PDF uses about 125,000 tokens. The safeguard against inadvertently fetching large content is a different parameter, `max_content_tokens`.

Pick its value from your use case and budget. As reference points, an average 10 kB webpage takes about 2,500 tokens and a 100 kB documentation page about 25,000.

The parameter exists in both products. In the Messages API it goes on the `web_fetch` tool in the request's `tools`. In Managed Agents it goes on the agent toolset's `web_fetch` entry, where `max_uses` is not available.